**Incident review: a Go service kept a turn it meant to throw away**

*Background.* A team runs Claude agents through the tool runner, a beta SDK helper that sends Messages API requests, executes the tools Claude calls, and maintains the message history. After each tool-call turn it normally performs an automatic append, adding the assistant message and tool results to that history.

*What happened.* An engineer with Java and PHP experience wrote the Go version and assumed that editing a parameter would drop the current turn:

```go
runner := client.Beta.Messages.NewToolRunner(
	[]anthropic.BetaTool{getWeather},
	anthropic.BetaToolRunnerParams{
		BetaMessageNewParams: anthropic.BetaMessageNewParams{
			Model:     anthropic.ModelClaudeOpus5_6,
			MaxTokens: 1024,
			Messages: []anthropic.BetaMessageParam{
				anthropic.NewBetaUserMessage(anthropic.NewBetaTextBlock(
					"What's the weather in Denver?",
				)),
			},
		},
		MaxIterations: 10,
	},
)

for {
	message, err := runner.NextMessage(ctx)
	if err != nil {
		log.Fatal(err)
	}
	if message == nil {
		break
	}
	runner.Params.MaxTokens = 2048
}
```

The new limit reached the next API request, but the turn stayed in the history.

*What was correct.* The loop structure was sound. It checks `err` first, and it leaves when `NextMessage(ctx)` returns a nil message, which signals a completed conversation.

*Root cause.* The assumption holds in the other two SDKs. In Java, `runner.setNextParams()` inside the loop makes the turn user-managed: the yielded message is discarded and the next request carries exactly the supplied parameters, usually derived from `runner.params()`. In PHP, `setMessagesParams()` or `pushMessages()` inside `foreach ($runner as $message)` cancels the append, and the conversation resumes from the state that was set, while `getParams()` is the method for reading state. Go is the exception. Its runner adds the assistant message and tool results unconditionally, and no change to the public `Params` field switches that off.

*Action.* The team now treats `runner.Params` in Go as a way to adjust the following request and never as a retry mechanism.